So that idle sessions keep their `/workspace` files whichever release you start, a rollback of self-hosted Claude Managed Agents edits the configuration of the old release and the new one alike. Note the limit that the new release uses, then replace it with `0`, the value that disables idle cleanup. Docker Compose keeps this limit in `CMA_SANDBOX_WORKSPACE_KEEP` in `.env`. Kubernetes keeps it in the sandbox values files as `dispatcher.retentionDays`, and a file that doesn't set it is left unchanged.